**We clone the prod database to test upgrades. Any danger to stored files?** *The test server would reuse the production config for self-hosted Claude Managed Agents, storage settings included.*

Yes, and the danger is data loss. A server running on a copy of your database can delete files in the file store, the bucket or directory that holds file contents for the Files API (in preview on self-hosted servers). A staging or upgrade-test server built from a clone is exactly that case. The rule is that only one deployment should have access to a given store. Before the test server starts, make sure it has no access to production's store. A database backup wouldn't recover deleted files, because it doesn't include their contents.